**Watching a file rewind happen with the Claude Agent SDK**

A simple way to see an agent's edit get undone is to give it a tiny file, let it make a visible change, and then restore the original. The Claude Agent SDK's interactive file checkpointing example does exactly this. With the SDK already installed, you save a four-function arithmetic helper as `utils.py` (Python) or `utils.ts` (TypeScript), and the agent writes doc comments into it. The script then asks whether to rewind. If you say yes, the comments disappear and the earlier content returns. Only files on disk are restored; the conversation history stays intact.